The GitHub App used for Claude Tag Bundles reaches the repositories that its installation covers. This holds on github.com, where the App is Claude's GitHub App, and on a GitHub Enterprise host that's set up in claude.ai, where it is that host's GitHub App. The rule applies to Bundle repositories in the Claude Tag API, which is in beta and available to Claude Enterprise organizations only.